Nadia leads a platform team at a logistics company, and her rule is that the team adopts a tool feature only after it has reached general availability. A colleague wants Claude Code to use skills that come from an MCP server the team already connects to. (MCP and Agent Skills are open standards that Claude Code works with.) She asks whether that feature has reached the stage she requires.

It has. Skills from MCP servers became generally available in Claude Code 2.1.353, released on December 18, 2026. Her rule therefore no longer stands in the way of skills supplied by an MCP server. To see whether each teammate's machine is on that release or a later one, she can have them print the installed version:

```bash
claude --version
```